A bare `$agent->id` is one way for a Claude Managed Agents session to refer to its agent in PHP, and stating the version alongside the ID is another. For an agent with MCP servers, the creation call also receives the environment ID, `asyncTools: ['type' => 'enabled']`, and the IDs of vaults storing credentials for those server URLs. The ID-plus-version reference is built by the beta class `Anthropic\Beta\Sessions\BetaManagedAgentsAgentParams`. Claude PHP SDK releases before 1.0.0 need `type:` on most `::with()` calls.

```php
$agentRef = \Anthropic\Beta\Sessions\BetaManagedAgentsAgentParams::with(
    id: $agent->id,
    version: $agent->version,
);

$session = $client->beta->sessions->create(
    agent: $agentRef,
    environmentID: $environment->id,
    asyncTools: ['type' => 'enabled'],
    vaultIDs: [$vault->id],
);
```